Sometimes an administrator reviews a Claude Managed Agents risk detection finding and concludes that the flag was raised in error. Such a flag can be dismissed, though there is no undo afterward, so the evidence is worth checking first. The command is in the menu (⋯) on the row for that session, and its label is **Dismiss session**.